LinkedIn, company pages, news and GitHub can all hold details about someone's professional life. One Claude Agent SDK demo reaches these sources through web search, collecting material about a named person so that it can build a resume for them. The demo that works this way is Resume Generator, in the anthropics/claude-agent-sdk-demos repository.